The response file is how a customer who holds their own bucket answers a Safety Case under Enterprise Frontier Safeguards (EFS) on Claude Platform. On Google Cloud Storage, it goes in the customer's own folders. The company that serves the customer through Claude Platform can't respond on their behalf. Anthropic also sends the customer no notification of a Safety Case, so the customer sets up alerts for new files. The company should explain all of this when it sets up the linked workspace.